**Using a spend commitment on agents and products from other companies**

A customer that has committed to spending with Anthropic can direct part of that commitment toward agents and products from companies like CrowdStrike, Cursor, Harvey, and Snowflake. Anthropic's wording is "a portion of your committed Anthropic spend," and the four companies are given as examples. The route for doing this is Claude Marketplace, where Anthropic brings together connectors and plugins, Claude-powered agents and products, and service partners.